Claude Mythos 5.1 remains in service although Claude Mythos 5.2 is now the current Mythos model. Anthropic released version 5.1 on September 1, 2026 and lists its status as Active (verification required). Retirement will come no sooner than September 1, 2027. A migration guide explains what changes when moving from Claude Mythos 5.1 to Claude Mythos 5.2.